**Q: Which tools does Claude get from the Daffy MCP plugin? Exact names, please.**

Daffy MCP, the Claude marketplace plugin for checking a Daffy donor-advised fund, provides eight tools:

- `cancel_donation`
- `get_charity`
- `get_fund_balance`
- `get_portfolio`
- `get_statement_csv`
- `list_contributions`
- `list_donations`
- `search_charities`

Four of the names begin with `get_`, two begin with `list_`, and the remaining two are `search_charities` and `cancel_donation`. The plugin's listing groups what members can do into three areas: knowing where the fund stands, seeing giving history, and finding a charity among 1.5M+ US nonprofits.